**Computer use prompts: what goes where**

Computer use, the Claude API tool for desktop control, responds well to three kinds of prompt material. First comes the task: define it well and give explicit instructions for each step. Second come examples: when a task or UI interaction is repeatable, include screenshots and tool calls from successful outcomes. Third come tips: for a clear set of issues that keeps recurring, or for tasks you know about in advance, write explicit guidance in the system prompt. These practices are ways to improve the performance of supported models such as Claude Opus 5.5.